List Session Thread Events is a beta endpoint of the Claude API that belongs to Managed Agents. It reads back the events recorded for a single thread inside a session. The method is GET, and both the session and the thread appear in the URL:

```
GET /v1/sessions/{session_id}/threads/{thread_id}/events
```

The response contains the thread's events in a `data` array, along with a `next_page` cursor for fetching further results.